**Setting up memory directories without blocking the worker**

Creating a folder for each memory store ahead of time backfires on a self-hosted Claude Managed Agents host: the session's work item is refused, since the path is taken. Those per-store folders belong to the worker (`EnvironmentWorker` in Python, TypeScript or Go), which makes them when a session begins and removes them when it ends. An operator's share of the setup is limited to the parent directory, prepared before the worker starts:

```bash
sudo mkdir -p /mnt/memory && sudo chown "$USER" /mnt/memory
```